A media company wants its developers to reach Claude only through the Anthropic API or Amazon Bedrock. So far Samir, the platform administrator, has relied on a wiki page asking people not to use other services.

Claude Code's managed setting `allowedProviders`, in v2.1.285 or later, enforces the rule. It lists the services a machine may reach Claude through. Unset, which is the default, it lets any provider be used. Samir deploys this in `managed-settings.json`:

```json
{
  "allowedProviders": ["anthropic", "bedrock"]
}
```

A session on an unlisted provider is refused at startup, at login, and when it next contacts the API. Because of that last check, a developer who switches to an unlisted provider partway through a session is refused as well. The refusal message names what selected the provider and gives the steps to continue.